Claude Opus 5.6 keeps the reasoning of a conversation that arrives from any of four models: Claude Opus 5.5, Claude Sonnet 5.6, Claude Fable 5.2, or Claude Mythos 5.2. The reasoning is carried in thinking blocks, which are sent back with the conversation history. Claude Opus 5.5 is more limited here, as it can't read thinking blocks from Claude Sonnet 5.6, Claude Fable 5.2, or Claude Mythos 5.2.